**Q: I've laid out enough cells to care about geometry. I take it the floor view in Claude for Manufacturing is a rough schematic, not a scale drawing, so machine footprints won't be true?**

Correct. The `daily-production-report` skill draws every machine as a box whatever its real shape, and positions stay approximate. One line states that positions are schematic, not to scale.

Zones, the areas or cells from the plant's drawing, can keep more of their shape. A zone that is not a rectangle is drawn from its outline points when the saved layout holds them. When the layout has no such points, the zone is drawn as its bounding box, so an L-shaped cell would then appear as the rectangle that encloses it.